A Claude Tag agent, identified by an ID starting with `cagt_` in the subject of the identity tokens used for Federated agent access, belongs to one Slack channel. There are exceptions, such as a public channel shared with another workspace in the organization's Enterprise Grid. The agent does not carry over when a channel is rebuilt: deleting and recreating a channel creates a new agent with a new ID.